**Q: How do I show only expired keys when listing my organization's Claude API keys?**

Add `status=expired` to the request. The `status` query parameter on List API Keys (`GET /v1/organizations/api_keys`, in the beta organization section of the Claude API reference) filters by API key status.

```bash
curl "https://api.anthropic.com/v1/organizations/api_keys?status=expired" \
    -H 'anthropic-version: 2026-10-21' \
    -H "Authorization: Bearer $ANTHROPIC_API_KEY"
```

It accepts one of four values: `"active"`, `"archived"`, `"expired"` or `"inactive"`. Unlike `key_types[]` and `principal_ids[]`, which are arrays, `status` takes a single value. The parameter is optional, and each key object in the example response carries its own `status` field, so you can also leave the filter off and sort the keys in your own code.